**Get Per-User Cost response shape**

Get Per-User Cost (`GET /v1/organizations/analytics/user_cost_report`), a legacy Claude API endpoint available on a Claude Enterprise plan, returns a JSON object with five top-level fields. `data` holds the cost rows for the page. `data_refreshed_at` is the timestamp of the export that served the response. `has_more` says whether another page exists, and `next_page` is the cursor for fetching it. `organization_id` is the ID of the organization. The example omits the rows inside `data`.

```json
{
  "data": [],
  "data_refreshed_at": "2019-12-27T18:11:19.117Z",
  "has_more": false,
  "next_page": null,
  "organization_id": "org_013FP9SaFPBg7Kw7fetjn6cF"
}
```